**A colleague told me a bare miniprotein binder should stay in circulation for days. Does the Binder Gauntlet reference agree?**

No. The developability reference of the Binder Gauntlet skill (anthropics/life-sciences) ties half-life class to format, and it puts a bare binder under 30–50 kDa in the shortest class: it undergoes renal filtration and lasts minutes to hours. Longer classes come from a different format. An albumin-binding format lasts days, and an Fc format lasts days to weeks. These are classes implied by the format, not values worked out for a particular design, and the skill tells Claude not to claim pharmacokinetics derived from the sequence.